Code that collects the results of built-in tool calls from the beta Bedrock API of the Claude Platform has to check for two event types, because a result can arrive under either one. This is true whether events are listed or streamed, and whether they come from a session or from a session thread. The two types to handle are `agent.tool_result` and `user.tool_result`.